A university system runs Claude Enterprise with the central office as parent organization and each campus as a child organization. A developer in the central office must build one spending report covering all campuses and doesn't know which credential to request, or from whom.

The Usage and Cost Analytics API (in beta) reports token usage and cost, and Claude Enterprise organizations call it with a key that has the `read:analytics` scope. The person to ask is the primary owner, who does two things in order: turns on the Analytics API in claude.ai, then creates the key there.

The level at which the key is created matters for this report. To report across a parent organization's child organizations, the `read:analytics` key is created at the parent organization level, which here means the central office.